**Q: Total beginner question: adding a domain entry to my Claude Tag Bundle returned `domain_already_exists`. Do I have to delete the old one and create mine again?**

No, keep the one that's there and use it. When a request to add a domain entry fails with `domain_already_exists` (status `409`), the Bundle already holds an entry with the same `match` and `action` as yours, so it has the same effect as the entry that you wanted to create. Read its ID from `error.details.domain_id` in the response, and refer to that ID from then on.

This advice applies to adding an entry; the same code on an update request calls for different handling. The Claude Tag API is in beta and is available to Claude Enterprise organizations only.